Create-only and fixed fields each have their own 400 error on a Claude API message thread (beta). The create-only fields are `system` and `tools`: they belong on the create request that starts the thread, and a continue request that includes either one, even as `null`, is rejected with a 400. Fixed fields, such as `model` or `tool_choice`, go on every request with the create request's values. A different value returns a 400 with the code `thread_fingerprint_mismatch`, and the error message lists the fields that differ.